Adding Anthropic's official Claude API client to a project requires the right package name for the language. A Java project depends on `com.anthropic:anthropic-java`, and a Go project on `github.com/anthropics/anthropic-sdk-go/v2`. PHP developers find `anthropic-ai/sdk` on Packagist, while TypeScript developers find the similarly named `@anthropic-ai/sdk` on npm. For C#, the NuGet package is `Anthropic`, capitalized. Python (PyPI), Ruby (RubyGems), and Rust (crates.io, in beta) all share the lowercase name `anthropic`.